**Q: I just spotted a Mixpanel plugin in the Claude marketplace. I'm pretty new to all this, so what does it actually give my coding agent, and has Anthropic had anything to do with it?**

The Mixpanel plugin supplies Mixpanel skills for AI coding agents. Its listing in the Claude marketplace names five areas that those skills cover: analytics, dashboards, experiments, lexicon, and tracking implementation. So the scope reaches past analytics alone. Dashboards and experiments are each named as their own area, and tracking implementation is on the list alongside lexicon. On your second question, the listing is marked "Anthropic verified". The plugin works with the Mixpanel MCP server or with the mixpanel-headless SDK.